Before her team installs anything new, Hannah, an engineering lead, likes to know exactly what pieces come with it and which outside address it talks to. A colleague has asked to add a plugin that deploys managed databases from Claude, and Hannah wants an inventory first.

For the Aiven plugin in the Claude marketplace, the "What's included" list has three items. The first is a connector named Aiven, which connects to mcp.aiven.live; that is the address Hannah was asking about. The other two are skills. One, aiven-getting-started, is meant to get an agent from zero to a working Aiven service, with or without an Aiven account. The second, aiven-postgresql, covers fully managed, open-source PostgreSQL on Aiven. Hannah's inventory therefore reads: one connector to mcp.aiven.live and two skills.